An HR director, Samuel, wants Claude to look things up in the recruiting system from the hiring team's Slack channel and from no other. He asks his admin what it takes.

Claude Tag confines a credential to one channel in three steps:

1. Apply the credential to that channel and nowhere broader, not to the workspace or all of Slack. The first credential added for a service on the **Claude's connectors** tab applies in all of Slack once saved, so it should be added another way, such as from the channel's page.
2. Keep the channel private. Access on a public channel reaches anyone who joins, and it can carry over to public code channels (Slack channels dedicated to one piece of work) started from it.
3. Check the channel's **Claude's access** table, which lists the access that reaches the channel.